**The `claude mcp` workflow: add, list, use, remove**

`claude mcp add`, `claude mcp list`, and `claude mcp remove` cover the standard routine for connecting a Model Context Protocol (MCP) server to Claude Code. The first registers the server and the second reports its connection status. You then start a session and use the server. Removal at the end is optional cleanup.

```bash
claude mcp add --transport http claude-code-docs https://code.claude.com/docs/mcp
claude mcp list
claude
claude mcp remove claude-code-docs
```

Every server follows this sequence, though some insert one more step, such as signing in through a browser.